SOC 2 Type II is the standard to which Anthropic says its security controls are independently audited. Alongside that audit, the company states that customer data is encrypted in transit and at rest, and that its product and models have safeguards built in. Readers wanting the complete details are directed to the Trust Center. Anthropic makes these claims on its Claude for small business page.